An application that calls both older and newer Claude models may want a large `max_tokens` value to be handled the same way everywhere. On Claude 4.5 models and newer, the Claude API accepts a request even when input plus `max_tokens` overshoots the context window, and halts with the stop reason `model_context_window_exceeded` only if generation hits the limit. Earlier models answer with a validation error by default. To get the accept-and-stop behavior from them too, send the beta header `model-context-window-exceeded-2025-08-26`. Input that is too large on its own still fails with a 400 error.